**The volume rule in a research lead's `system` prompt**

The `system` prompt of the example "Research lead" in Claude Managed Agents (beta) picks a delegation mechanism by how much work there is. Independent, reading-heavy questions go to spawns of the worker agent "Web researcher", and larger volumes go to a workflow run. The relevant sentences are:

```text
Delegate each independent, reading-heavy question to Web researcher, one self-contained task per spawn, several in parallel. When there are more questions than a few spawns can cover, start a workflow run that gives each to Web researcher.
```

The same worker does the reading under either mechanism, and the threshold is phrased as "a few spawns" with no fixed number.